**Structured outputs with async tools**

Structured outputs are supported alongside async tools on the Claude Messages API. With async tools, a slow call is answered with `status: "running"` and its outcome follows later, and Claude can end its turn while that call is still running. A JSON response therefore isn't always the final answer. There are two ways to handle it: give your schema a field that says whether the work has finished, or check your application's own list of running calls before treating the response as final.